The Files API stores an uploaded image and returns a `file_id` that Claude API messages can reference, which keeps payloads small when a request has many images. It does not guarantee that 600 images will fit: requests with many large images can still fail below that count, so cut dimensions or file sizes, for example by downsampling, before the upload. Amazon Bedrock and Claude Models on Google Cloud (Google managed) accept only base64 sources. In the Python SDK:

```python
client = anthropic.Anthropic()

with open("vision-example.jpg", "rb") as f:
    file_upload = client.files.upload(file=("vision-example.jpg", f, "image/jpeg"))

image_block = {
    "type": "image",
    "source": {"type": "file", "file_id": file_upload.id},
}
```